Reporting the worst problems in a big Claude eval, each backed by example case IDs, requires audit results that can be aggregated and clustered by flag type. The model that audits each case is therefore asked for structured output, with the case's identifier, a flagged/reason pair per issue and a single summary rating of `ok`, `review` or `broken`. The closing line of the per-case auditor prompt defines this structured verdict:

```
Return JSON: {"case_id": "...", "flags": {"ambiguous": {"flagged": bool, "reason": "..."}, ...}, "overall": "ok" | "review" | "broken"}
```